Sound investment decisions and an understanding of competitive implications are the goals of AI training for executives, so that training should supply strategic context rather than mastery of prompt engineering. Managers have another job, which is turning strategy into daily practice from their position in the middle. Anthropic uses these two groups as examples when its Enterprise AI Transformation Guide argues that each audience needs its own learning journey.